Random gestures are what a multi-segment AI video tends to show when its three prompts each describe an unrelated micro-action, because the video model, Seedance (version 2.0 in the QuickDesign CLI), has no through-line to follow. The fix is to settle a storyline of three beats first, an open, a reveal and a close, then commit to a single arc and write every segment's action so that it moves that arc forward. This is the guidance of the QuickDesign skill's narrative-arc reference, `narrative-arc.md`, published in Anthropic's anthropics/claude-plugins-community repository on GitHub.